Before drafting her final project plan, a computational biologist wonders whether she has everything in hand from the earlier planning exercises. Phase 1 of Skill 8 (Integration and Synthesis), in the scientific-problem-selection skill of the Bio-Research plugin (anthropics/knowledge-work-plugins), is a checklist for that question. It lists the completed documents to collect:

- Skill 1: Problem Ideation Document
- Skill 2: Risk Assessment Matrix
- Skill 3: Impact Assessment Document
- Skill 4: Parameter Strategy Document
- Skill 5: Decision Tree Map
- Skill 6: Adversity Playbook
- Skill 7: Problem Inversion Analysis, if applicable

Only the Skill 7 document carries a condition, so she includes it if it applies to her project. The collection comes first because Skill 8 synthesizes these outputs into one project plan and communication strategy.